# Actors in the Usage and Cost Analytics API

An actor is the identity behind a request, such as a user or a service account. The Usage and Cost Analytics API (beta, header `anthropic-beta: analytics-usage-cost-2026-08-24`) treats the actor as a dimension to group and filter on, which is how it covers reporting that Claude Enterprise organizations previously took from the dedicated legacy endpoints `user_usage_report` and `user_cost_report`.

Grouping alone casts a wider net than those per-user reports did. A request with `group_by[]=actor` returns users, but it also returns rows for non-user identities, along with a row where `actor` is `null` that holds unattributed usage. Adding a type filter restores the one-row-per-user result:

```
group_by[]=actor&actor_types[]=user_actor
```

Selecting particular people is the job of `actor_ids[]`. It takes over from the legacy `user_ids[]` filter and accepts the same tagged `user_...` IDs.

Deleted users have their own switch, `exclude_deleted_users`, and it depends on the grouping. If the request lacks `group_by[]=actor`, the API answers with a 400 error. When the grouping is present, the switch removes only rows whose `actor` is a user marked `deleted: true`. It doesn't touch other identities or the `actor: null` row, so it can't stand in for the `actor_types[]` filter.

Actor grouping also combines with product filters. Per-user cost for Claude Code comes from the cost endpoint, `GET /v1/organizations/analytics/cost`, with these parameters:

```
products[]=claude_code&group_by[]=actor
```

Claude Console organizations have a second route to similar information in the Claude Code Analytics API, which reports each user's Claude Code activity and estimated cost.